An infrastructure contractor is adding a field to a sandbox policy, and NVIDIA's online documentation describes it differently from what she sees in her working setup. She needs to know which description to trust.

Her setup is the NVIDIA OpenShell quickstart for Claude Managed Agents in `anthropics/claude-quickstarts`, which is tested on OpenShell 0.1.2. The documentation pages under `docs.nvidia.com/openshell/latest` track the newest release, which may not be the tested one. When the two disagree, the tagged source is the one to use: the directory `docs/how-it-works/policies` at tag `v0.1.2` in the NVIDIA/OpenShell repository, which holds the same pages as they were at that version.

```
https://github.com/NVIDIA/OpenShell/tree/v0.1.2/docs/how-it-works/policies
```

The quickstart's advice is to read the relevant page before writing a field, and to look fields up instead of guessing them.